Holes appeared in a brewery group's archive of Claude events after its importer saved its position first, then crashed before writing the rows. The Compliance API Activity Feed pages newest first with cursors, and its backfill loop, which walks toward older activities, orders the steps the other way:

```text
cursor = stored_cursor
loop:
  if cursor is not null:
    page = GET /v1/compliance/activities?after_id={cursor}&limit=100
  else:
    page = GET /v1/compliance/activities?limit=100
  store(page.data)
  if page.last_id is not null:
    cursor = page.last_id
  if not page.has_more: break
persist(cursor)
```

With no saved cursor, the first request sends only `limit=100`. Each page's `data` is stored before the cursor moves to `last_id`, and a null `last_id` leaves the cursor untouched. The loop ends when `has_more` is false; a short page alone is no reason to stop. The cursor is written to durable storage last, once every page it covers is safely stored.